**Q: If I cancel Claude Max today, do I lose access right away? My renewal is in ten days and I'd hate to waste what I paid.**

You keep access. Cancelling a Claude Pro, Max, or Ultra subscription takes effect at the end of the current billing period, so you can continue using your paid plan for the remaining ten days. Waiting until the last moment carries a risk, though: to avoid being charged for the next billing period, you need to cancel at least 24 hours before your next billing date. With ten days left, cancelling now meets that deadline and still leaves you on Max until the period ends.